**Q: If I run a brand name through the trademark clearance skill in Anthropic's claude-for-legal repo, will it tell me the name is cleared to use?**

No. The `clearance` skill, part of the IP Counsel plugin (`ip-legal`) in the GitHub repository anthropics/claude-for-legal, is a first pass at trademark clearance. It combines two checks. The knockout check looks for intrinsic problems that kill a mark regardless of prior registrations, and the similar-marks check looks for marks that resemble yours. The output is a list of flags for an attorney, and the skill is explicit that this is not a clearance opinion. Its own description ends with the sentence "This skill never concludes a mark is clear."